`plugin_errors` is the array in a Validate Plugin Marketplace Archive report with one entry per plugin that a synchronization into claude.ai would skip entirely. In the example report, an entry has three fields, `error`, `error_code` and `name`:

```json
"plugin_errors": [
  {
    "error": "error",
    "error_code": "marketplace_sync_plugin_missing_manifest",
    "name": "name"
  }
]
```

`marketplace_sync_plugin_missing_manifest` is a sample `error_code`, and entries are keyed by the plugin's name in `marketplace.json`. The endpoint belongs to the Plugins API, which only Claude Enterprise organizations can use; Claude Platform (Claude Console) and HIPAA-readiness organizations cannot.